**Writing my own HTTP wrapper for the Compliance API Activity Feed. How do I authenticate, and is there a version to pin?**

Send two headers to `api.anthropic.com`. The key goes in `x-api-key`, and the version goes in `anthropic-version` with the value `2026-10-21`:

```bash
curl --fail-with-body -sS \
  "https://api.anthropic.com/v1/compliance/activities?limit=1" \
  -H "x-api-key: $ANTHROPIC_COMPLIANCE_ACCESS_KEY" \
  -H "anthropic-version: 2026-10-21"
```

The key can be a Compliance Access Key or an Admin API key, provided it has the `read:compliance_activities` scope. Keep the host and the authentication configurable in your wrapper if it might run elsewhere: on Claude Models on Google Cloud (Anthropic managed) and on Claude Platform on AWS, you use that platform's base URL and credentials in place of a key.